`has_more` and `next_page` are the stop signals for two different paging loops in a Claude Enterprise project cost workflow. The Usage and Cost Analytics API cost report, whose project grouping is in beta, is requested again until `has_more` is `false`. The name lookups, Get Chat Project Usage and Get Project Usage in the Claude Enterprise Analytics API, are requested again until `next_page` is `null`. Both loops pass the last response's `next_page` value as `page`. The SDK and the `ant` CLI can handle the paging for you.